**Q: We run on Managed Agents, but another team here uses the Agent SDK. I assume anthropics/commerce-agents makes you write a separate prompt and toolset for each platform?**

No, it doesn't. In the anthropics/commerce-agents repository, each of the two agents, the customer-facing shopping agent and the staff-facing merchant agent, is defined once. That single definition covers the prompt, the skills, the tool contracts and the gates. The same definition then runs in three places: on the Messages API, on the Claude Agent SDK and on Managed Agents. Your team and the other team would be working from one shared agent definition. To show this in practice, the repository includes four runnable verticals (retail, travel, telecom and entertainment), and each shows both agents over the same libraries.